**clickhouse-js-node-rowbinary is decode-only, correct? I also need to produce RowBinary.**

Not correct; it works in both directions. The `clickhouse-js-node-rowbinary` skill, included in the ClickHouse Best Practices plugin for Claude, generates TypeScript/JavaScript code for ClickHouse RowBinary streams used with the ClickHouse HTTP server. Its description says the generated code "reads/decodes AND writes/encodes" those streams, with the AND in capitals. It also says the skill should be used whenever a user wants to parse or produce RowBinary. Your need to produce a stream falls on the writing and encoding side, and the same skill handles the reading and decoding side.